**Q: Can you show me how to wire up a hook in the Python Claude Agent SDK? I can't work out the function signature or where it gets attached.**

In `claude_agent_sdk`, a hook callback is an async function that takes `input_data`, `tool_use_id`, and `context`. You wrap it in a `HookMatcher`, list that under an event name in the `hooks` dictionary of `ClaudeAgentOptions`, and pass the options to `ClaudeSDKClient`:

```python
from claude_agent_sdk import ClaudeSDKClient, ClaudeAgentOptions, HookMatcher

async def protect_env_files(input_data, tool_use_id, context):
    return {}  # no decision; add your checks here

async def main():
    options = ClaudeAgentOptions(
        hooks={
            "PreToolUse": [HookMatcher(matcher="Write|Edit", hooks=[protect_env_files])]
        }
    )
    async with ClaudeSDKClient(options=options) as client:
        await client.query("Create a .env file")
        async for message in client.receive_response():
            print(message)
```

`PreToolUse` makes the callback run before a tool call, and the `"Write|Edit"` matcher limits it to Write and Edit calls.